A dance-studio scheduling product queues jobs for its assistant, and some jobs carry small per-run adjustments. The developer is defining a validation schema for those adjustments and needs to know exactly which keys are legal.

The matching structure in Claude Managed Agents is the `agent_with_overrides` object, passed as the `agent` parameter at session creation to change configuration for that session alone. It consists of:

- `"type": "agent_with_overrides"`
- `id`, the agent's ID
- `version`, optional, defaulting to the latest
- any combination of `model`, `system`, `tools`, `mcp_servers` and `skills`

A Python example that pins the version and changes only the prompt:

```python
session = client.beta.sessions.create(
    agent={
        "type": "agent_with_overrides",
        "id": agent.id,
        "version": agent.version,
        "system": "Help plan the spring recital timetable.",
    },
    environment_id=environment_id,
)
```

Overridable fields left out are inherited from that agent version, and supplied values replace the agent's values in full.